When a prior authorization request falls short on its required medical necessity criteria, Anthropic's Prior Authorization Review Skill by default recommends PENDING and asks for more paperwork. What it asks for depends on the rating. The specific missing documentation is requested when required criteria are rated INSUFFICIENT, while additional clinical documentation is requested when they are rated NOT_MET. These two rules belong to Lenient Mode, the default policy in the skill's `references/rubric.md` file in the anthropics/healthcare repository on GitHub.